**The three steps of a Message Batch**

A Message Batch groups many Claude API requests so that Claude can answer them later. Working with one takes three steps:

1. Send all the requests in one call.
2. Get the results once Claude finishes, which can take up to 24 hours.
3. Check which requests succeeded or failed, and send the failed ones again.

Failed requests are resent by putting them in a new batch.